**`environment_id` in the Claude Tag API**

`environment_id` controls where sessions run. The Claude Tag API, a beta available only to Claude Enterprise organizations, accepts two kinds of ID for it:

- An active environment, whose ID uses `env_`
- A self-hosted runner pool, whose ID uses `ccpool_`

The setting can be stored on a Slack channel, on its workspace or in the organization's Slack defaults. The nearest level's value applies, and the value is `null` if no level sets it.